**Q: I need to ask our Claude Owner for permissions and a budget for the On-Call Kit pilot, and honestly I have no idea what to request. What's reasonable?**

The On-Call Kit's TAG-SETUP.md has a template message for this. It asks the Owner for an access bundle, meaning Claude Tag's own service-account credentials, scoped to your on-call channel with read-only connections to your metrics tool, log tool, GitHub org or repo, and pager tool. The pager is limited to "read incidents only — no paging permission yet". For money, it asks for a spend limit and suggests that if you have no number yet, a few hundred dollars is a common ceiling for a pilot month. The pilot itself measures the real figure.